Forty calls to list effective limits plus thirty calls to set per-user overrides within one minute add up to seventy, which is too many for a single Claude Enterprise organization. Neither endpoint reached sixty alone, but the Spend Limits API totals requests over all eight of its endpoints. The ceiling is 60 requests per minute per organization, and whatever exceeds it is answered with 429 Too Many Requests.